Claude Design, according to Anthropic, lets people who are not designers produce polished, on-brand work. The company names three kinds of output in this claim: a deck, a one-pager and a prototype. Its page for the webinar "Getting Started with Claude Design" opens with the line, "You don't need to be a designer to build a polished, on-brand deck, one-pager or prototype." On-brand here means following the company's brand guidelines.